**Self-test: spot the fault in three Claude API tool loops**

*Problem 1.* A manual loop uses web search, a server-side tool. When a response has `stop_reason: "pause_turn"` (the server's sampling loop reached its iteration limit), the loop replaces the previous paused assistant message with the newest one to keep `messages` short. What can go wrong?

*Answer.* The API can return a 400. A later response may open with the result of a tool call issued in an earlier response, and the request is rejected if that call is absent. Every paused response stays in `messages`.

*Problem 2.* A TypeScript service on an `@anthropic-ai/sdk` release older than 0.121.0 uses the beta tool runner, the SDK helper that loops over tool calls. It treats the runner's final message as the finished answer. Is that safe?

*Answer.* It is not. Those releases end the runner on a paused turn and return that turn as the final message without an error, as do Python releases before `anthropic` 1.1.0. On such versions, `pause_turn` has to be handled in a manual loop.

*Problem 3.* A Python agent on the tool runner tries to block a `delete_record` call by taking over the loop with `runner.append_messages(message, tool_results)`. Is the delete prevented?

*Answer.* No, the function still runs. Taking over can stop it in TypeScript, Java, PHP and Ruby, and in TypeScript and PHP only when a `tool_result` is pushed for every call. It does not stop it in Python or C#. Go has no takeover, so its gate lives in the tool's handler. The recommended design for human approval is a manual loop that asks inline, before calling the function.